**Reference entry: `BetaManagedAgentsUserCustomToolResultEventParams`**

*Product:* Managed Agents, Java SDK (`client.beta()` namespace)

*Package:* `com.anthropic.models.beta.sessions.events`

*Purpose.* When an agent calls a custom tool, the session emits an `agent.custom_tool_use` event and the client application does the work. This class is the event that carries the tool's output back into the session.

*Builder methods.*

| Method | Value |
|---|---|
| `.customToolUseId(...)` | The id of the `agent.custom_tool_use` event being answered, for example `"sevt_abc123"` |
| `.addTextContent(...)` | The tool's output as text, for example `"All 42 tests passed."` |

*Delivery.* The built object is not sent on its own. It is wrapped in `EventSendParams` with `addEvent`, and the wrapper goes to the session's `send` call along with the session id.

```java
import com.anthropic.models.beta.sessions.events.BetaManagedAgentsUserCustomToolResultEventParams;
import com.anthropic.models.beta.sessions.events.EventSendParams;

var result = BetaManagedAgentsUserCustomToolResultEventParams.builder()
    .customToolUseId("sevt_abc123")
    .addTextContent("All 42 tests passed.")
    .build();

client.beta().sessions().events().send(session.id(), EventSendParams.builder()
    .addEvent(result)
    .build());
```

*Preconditions.* The tool call event has an `evaluated_permission` field, and the client inspects it before running the tool or building a result.

- With `ask`, the call must be confirmed before the tool runs. The result is sent after that.
- With `deny`, the tool must not run and no answer of any kind may be sent. This class is therefore never used for a denied call.

*Typical mistake.* Code that goes straight from receiving the event to running the tool and calling `send` bypasses both rules. It executes unconfirmed `ask` calls and replies to denied ones.